**Q: I gather we could keep ServiceNow as the official record and still have Claude produce markdown specs and plans. Is that a supported setup?**

Yes, it is one of two single-source-of-truth configurations in Anthropic's AI-native SDLC playbook (August 21, 2026). With the legacy system as the source of truth, Jira, ServiceNow or the requirements tool holds the authoritative record and the markdown files are working copies. Claude reads the record at the start of the session and writes the outcome back through an MCP connector in the same session that produced the spec or plan.

The alternative makes the repo authoritative: the markdown artifacts are the record, and the legacy system references files within commits. The playbook says this can be one of the cleanest configurations for engineering-led organizations, since all records live in one tool with one timestamp authority.